Running `ant apply` syncs Claude Managed Agents definitions that live as version-controlled files. The command is part of the Anthropic CLI and covers both agents and environments.

```bash
ant apply
```

Defining these resources in files and syncing them this way is the recommended practice. Creating them from code, for instance with `$client->beta->agents->create` in the Anthropic PHP SDK, remains available for projects that must provision programmatically, and even then the create call goes in setup rather than in the request path.